# Comparison: `jobs.query` and `jobs.insert` in BigQuery

The bigquery-api skill in Anthropic's claude-tag-plugins repository documents two BigQuery REST methods for running SQL. In the paths, `{p}` is the project.

| | `jobs.query` | `jobs.insert` |
|---|---|---|
| Endpoint | `POST /projects/{p}/queries` | `POST /projects/{p}/jobs` |
| Style | Synchronous | Asynchronous |
| SQL location | `query` at the top of the body | `configuration.query.query` |
| Time field | `timeoutMs` | `configuration.jobTimeoutMs` |

**Body layout.** The `jobs.query` body also holds `useLegacySql` (`false`), `maxResults`, `dryRun`, `parameterMode`, `queryParameters`, `defaultDataset` and `labels`. With `jobs.insert`, `configuration.query` carries `useLegacySql`, `parameterMode`, `queryParameters` and `defaultDataset`, plus `destinationTable`, `createDisposition`, `writeDisposition`, `priority`, `allowLargeResults` and `maximumBytesBilled`. Its `dryRun` and `labels` fields go directly in `configuration`.

**Scheduling.** The `priority` field of `configuration.query` defaults to `INTERACTIVE`, which counts against the concurrent-query limit. `BATCH` jobs are queued and face no concurrency limit, though they may wait.

**Parameters.** Both methods list `parameterMode` and `queryParameters`. A `NAMED` parameter in a query job configuration looks like this:

```json
{"name": "x", "parameterType": {"type": "INT64"}, "parameterValue": {"value": "42"}}
```

Arrays and structs are typed with `parameterType.arrayType` and `parameterType.structTypes`, and their values go in `parameterValue.arrayValues` and `parameterValue.structValues`.

**Follow-up calls.** Status comes from `jobs.get` (`GET /projects/{p}/jobs/{jobId}`, with `location`), which returns `statistics`, `status.errorResult`, `status.errors[]` and a `status.state` of `PENDING`, `RUNNING` or `DONE`. Results come from `jobs.getQueryResults` (`GET /projects/{p}/queries/{jobId}`), controlled by `location`, `maxResults`, `pageToken`, `startIndex` and `timeoutMs`.